Suppose an organization wants Claude Code to accept plugins from the official marketplace and its own, have both marketplaces registered on every machine, turn on two company plugins for everyone, and refuse the `--plugin-dir` flag. One managed settings document does all of this. Allowing is the job of `strictKnownMarketplaces`, registering belongs to `extraKnownMarketplaces`, force-enabling goes in `enabledPlugins`, and the flag is rejected by `disableSideloadFlags`:

```json
{
  "strictKnownMarketplaces": [
    { "source": "github", "repo": "anthropics/claude-plugins-official" },
    { "source": "github", "repo": "your-org/*" },
    { "source": "skills-dir" }
  ],
  "extraKnownMarketplaces": {
    "claude-plugins-official": {
      "source": { "source": "github", "repo": "anthropics/claude-plugins-official" }
    },
    "your-marketplace": {
      "source": { "source": "github", "repo": "your-org/your-marketplace" },
      "autoUpdate": true
    }
  },
  "enabledPlugins": {
    "code-formatter@your-marketplace": true,
    "deploy-helper@your-marketplace": true
  },
  "disableSideloadFlags": true
}
```